**Q: What does Claude actually do differently during a search with dynamic filtering on? I'd like a description from someone who has used it.**

A: Gareth Jones, Product and Research Lead at Quora, the company behind the Poe platform, described Claude Opus 4.6 with dynamic filtering in Anthropic's February 17, 2026 announcement. He said the model "behaves like an actual researcher, writing Python to parse, filter, and cross-reference results rather than reasoning over raw HTML in context." Dynamic filtering is Anthropic's name for this behavior in its web search and web fetch tools: code filters the search results first, and only the relevant parts are loaded into the context window.